The Files API on Claude Platform is out of beta and normally works with no beta header, but one kind of listing breaks that pattern. Asking for only the files that belong to a Claude Managed Agents session depends on the Managed Agents beta and needs `managed-agents-2026-04-01`. The header has to be added by hand because `client.beta.files` leaves it off. The case arises whenever `files.list` is filtered by `scope_id`.